Getting an AI agent to finish a research task across large datasets on its own was a goal that one trading firm's developers pursued for years with difficulty. Their first efforts were frustrating and inconsistent, according to Anthropic's customer case study "Frontier intelligence a trading firm can trust." Those developers worked at Jane Street, a global trading firm whose edge, the case study says, depends on the quality and speed of its quantitative research.